"I'm signed in as Admin, so why does my view differ from yours?" a developer at a laundromat-chain software vendor asks a colleague. Both are tidying the separate project areas they created on Claude Platform on AWS for each regional rollout.

Those areas are workspaces, each bound to one AWS region, and the Claude Console lists them on the **Workspaces** page. With the Admin role, a user can also create, rename, and archive workspaces there.

The role is only half of the answer. The **Workspaces** page goes through the AWS gateway, where IAM actions govern access, so what either role (Admin or Developer) can view and manage on it depends on the IAM policies of the principal that signed in. The two colleagues should compare those policies. Spend limits are the exception on this page: they don't go through the gateway and bypass IAM action checks.